**Change request: archive the "Spring Demo" workspace on Claude Platform**

**Change.** Deactivate Spring Demo, a workspace (a division of our Claude Platform organization) used for an event that is over.

**Method.** In the Claude Console, open the workspace's three-dot **More actions** menu and select **Archive workspace**. The Admin API does the same thing. With the Python SDK and an Admin API key in `ANTHROPIC_API_KEY`:

```python
import anthropic

client = anthropic.Anthropic()

workspace = client.organization.workspaces.archive("wrkspc_01JwQvzr7rXLA5AGx3HKfFUJ")

print(f"id: {workspace.id}")
print(f"archived_at: {workspace.archived_at}")
```

**Impact.**
- All Developer API keys created for the workspace are archived within seconds.
- Organization-scoped keys lose the ability to act in this workspace.
- Historical data is kept for reporting.
- The Admin API continues to list the workspace's keys, each marked as archived.

**Rollback.** None exists. Archiving is permanent, so approval has to come after key owners confirm that nothing still depends on the workspace.

**Alternative considered.** If the team only wants to reuse the workspace under a new label, **Edit details** in the same **More actions** menu changes its name or color and avoids archiving.

**Reviewer checks.**
1. Confirm that the ID belongs to Spring Demo and not to the Claude Code workspace, which Anthropic creates when members sign in to Claude Code. Archiving that one would leave the organization's members unable to sign in to Claude Code through Console billing, with no way to undo it.
2. Confirm that the target isn't the default workspace, which can't be archived, renamed or deleted.